`recording.completed` is the Zoom event handled by `handleRecordingCompleted` in the Zoom plugin's webhook server example, part of Anthropic's knowledge-work-plugins repository. The handler reads the `recording_files` array from `payload.object`. Each file in it has a `file_type`, a `download_url` and an `id`. For downloading the recordings, the example refers to recording-pipeline.md.

```javascript
const { id, uuid, topic, recording_files } = payload.object;

recording_files.forEach(file => {
  console.log(`- ${file.file_type}: ${file.download_url}`);
  // downloadRecording(file.download_url, file.id);
});
```